# What must match between devices after a copy of Claude Desktop on 3P data

Claude Desktop on third-party (3P) keeps a user's conversations and settings on the device. One way to take them to a new device is a copy, in which an administrator places the user's application-data directory and related folders at the same paths on the new machine. Both devices need the same platform (macOS, Windows, or Linux), the same OS user name, and the same home-directory path.

When chats, tasks, Code sessions, or projects fail to appear after such a copy, the administrator checks file ownership, the `ant-did` file, and the organization. The ownership check confirms that the user owns the copied files. The other two checks compare the new device with the old one.

The `ant-did` file is located in the application-data directory, and its contents on the new device must be the same as on the old device. A mismatch means starting the whole copy over from step 1.

How the organization is compared depends on the source of the configuration. Under MDM (mobile device management), the setting to compare is `deploymentOrganizationUuid`. Either both managed configurations give it the same value, or both leave it unset.

Under the Enterprise Admin Console, the comparison is between the organization names in the account menu at the bottom of the sidebar. When the new device shows another name and no managed profile is keeping it off the admin console, the user chooses the correct organization from that menu and signs in if the app asks. When such a profile is present, the administrator removes it instead, and the user relaunches the app and signs in if prompted.